The architect of a construction estimating tool wants to see when Anthropic staff view the tool's Claude API prompts. He has blocked out a sprint for setting up a company-owned cloud encryption key, believing that the audit records depend on it.

They do not. Access Transparency, which writes `anthropic_access` events to the Compliance API Activity Feed for human views of covered content, does not require customer-managed encryption keys (CMEK). It is available to eligible customers, and he can ask his Anthropic account representative about it.

The two features do interact. Attaching a customer-managed key can turn Access Transparency on. With CMEK in place, content preserved for safety reasons is re-encrypted outside the customer's key, and that preservation emits a separate `cmek_preserve` event on the same feed. It carries the same fields as `anthropic_access`, so one parser handles both types.